`routes`, in the proxy config of an MCP tunnel on Claude Platform (research preview), maps route names to the `http://host:port` addresses of upstream servers. It must be written as a YAML map:

```yaml
routes: { name: http://host:port }
```

If `routes` is written as a YAML list, the proxy exits with `cannot unmarshal !!seq into map[string]string`.